Booking a Zoom workspace through the API means a POST to `/workspaces/{workspaceId}/reservations`, operation `createReservation`, and a GET on the same path shows the workspace's reservations through `listReservations`. An individual booking lives at `/workspaces/{workspaceId}/reservations/{reservationId}`, which accepts GET to read it, PATCH to update it and DELETE to delete it. Its questionnaires are listed by a GET on that path with `/questionnaires` appended. The partner-built Zoom plugin in anthropics/knowledge-work-plugins documents these calls in its Rooms API reference, `rooms.md`.